Questions to a hospital lab's equipment assistant all share one long cached prompt full of instrument procedures. When Claude declines a question, the developer wants to choose the next model by the hour of day and the length of the work queue, logic that belongs to this app alone.

Of the three ways to retry a Claude API refusal (a response with `stop_reason` set to `refusal`) on another model, writing your own retry is the one meant for custom logic. The other two, server-side fallback and client-side fallback, are beta options: the first retries inside one request, and the second is a setting on the SDK client.

A hand-written retry brings two duties. The developer writes and maintains the code, and the code redeems fallback credit, which is how the retry avoids paying for a second cache write. Skipping the credit means paying to cache that long prompt again.